To change some metadata keys on a work item in a self-hosted environment while leaving the other keys alone, a Claude API client needs a merging update. That behavior comes from a POST request whose path names two strings: the environment, as `environment_id`, and the work item, as `work_id`. The full route is `/v1/environments/{environment_id}/work/{work_id}`, and this beta endpoint is named Update Work Item.